**Q: I typed `/hooks` in Claude Code expecting to add a new hook from there, but I can't change anything. Is it broken?**

Nothing is broken. The `/hooks` command in Claude Code opens a read-only list of the hooks you have configured, so it shows them but doesn't let you create or edit them.

Hooks, the commands that Claude Code runs at specific points in its lifecycle, are set up by editing `settings.json` directly. A sensible workflow is to add the hook to `settings.json` first and then run `/hooks` to confirm that the new entry appears in the list. Treat `/hooks` as the place to check your configuration and `settings.json` as the place to change it.